Dele is scripting a pre-check for his department's claude.ai plugins. His first draft encodes the zip as text inside a JSON body, and his second names the upload field `file`. Neither matches what the server expects.

Validate Plugin Marketplace Archive (`POST /v1/organizations/plugin_marketplaces/validate_archive` in the Claude API) takes a form upload. The request carries `Content-Type: multipart/form-data`, and the marketplace `.zip` goes in as a file in the form field named `archive`. In curl, the two arguments are:

```bash
-H 'Content-Type: multipart/form-data' \
-F 'archive=@/path/to/archive'
```

The part must have a filename. A part without one, a second archive part or any other form field is a 400. The zip must be DEFLATE- or STORE-compressed and at most 32 MB; a larger one is a 413. The endpoint is limited to Claude Enterprise organizations, excluding Claude Platform (Claude Console) organizations and those with HIPAA readiness enabled.